## What goes inside the browser's container, and what stays out

The API key, the toolset object and the model loop should never live next to a browser that visits pages chosen by a model. Each session gets its own container or VM holding the browser with a new profile and without credentials. Nothing is mounted there except the download directory and the directories approved for uploads, and the model's other tools must not share its filesystem. This arrangement is the isolation safeguard for drivers of `browser_toolset_20260801`, the Anthropic TypeScript SDK's beta browser toolset.